Before his company rolls out Claude's browser extension, a network engineer named Wei wonders whether he must write a fresh set of rules for its conversations. He already spent a week tuning rules for the company's other Claude traffic.

Claude in Chrome, the extension that allows Claude to read, click, and navigate websites, sends its chat traffic through the existing Claude endpoints:

- `claude.ai`
- `api.anthropic.com`
- `platform.claude.com`

Any controls that an organization has set on those endpoints apply to the extension too, so Wei's rules already cover its chat traffic.

Chat isn't the extension's only connection. It also connects to `wss://bridge.claudeusercontent.com`, the same bridge endpoint that Claude Desktop uses, and to standard telemetry services. In a restrictive network environment, Wei needs to allow these connections as well.